Getting ready to use ngrok involves a one-time authtoken step, and a given task may call for the agent CLI, an SDK, or infrastructure-as-code. One skill in the Ngrok Agent Skills plugin for Claude checks what is installed already, guides the user through that authtoken step, and leaves them authenticated for the surface their task requires. That skill is ngrok-setup.